A game studio hosts GitLab on its own server. Hye-jin, a tools programmer there, expected her assistant to notice failing builds and reviewers' remarks on her merge request, but it reported that it couldn't see them.

She relies on `/ship`, the Claude Code command that opens a merge request or pull request, has Claude review the change, and keeps Claude working on the request from her session. With a self-hosted GitLab or Bitbucket server, two messages can mean that Claude Code can't use the server's web API yet:

```
gh can't read a pull request from this checkout
Claude can't see checks or comments on
```

The first one names `gh`, the GitHub CLI, yet it can be a sign of this problem on a GitLab or Bitbucket server. For either message, the fix is to set up the server for Claude Code, and Hye-jin does that from a terminal.